**Claude Opus 5: release date, price and platforms**

Claude Opus 5, requested with the model ID `claude-opus-5`, came out on July 24, 2026. Anthropic described it as a step-change improvement over Claude Opus 4.8 and left the price where Claude Opus 4.8 had it, at $5 / $25 USD per MTok (million tokens). At release it could be reached through the Claude API, Claude in Amazon Bedrock, Claude Platform on AWS, Claude Models on Google Cloud (Google managed), and Claude in Microsoft Foundry.